**Q: Our security lead asks what sits between a hostile user and our Claude customer service bot. Is "the model handles it" an acceptable answer?**

It's an incomplete one. Anthropic's customer support agent guide, whose sample chatbot runs on `claude-opus-5-6`, describes Claude as inherently resilient to misuse, out-of-scope queries and inappropriate responses, and it still recommends extra steps for a deployed chatbot.

For hostile users, the relevant step is mitigating jailbreaks, meaning attempts to exploit model vulnerabilities in order to generate inappropriate content. Methods such as harmlessness screens and input validation are meant to prevent that. A fuller answer for your security lead names both layers: the model's own resilience, plus the input and output guardrails that your application adds on top.